**I'd like to know which server Claude downloaded a connector file from. Some entries show a wildcard and others show nothing at all. What's going on?**

The field you want is `source_origin` on the `claude_file_imported` activity, returned by the Compliance API at `GET /v1/compliance/activities`. It gives the scheme, host and port that the file came from, such as "https://files.example.com", without the path and query.

A wildcard is the result of masking. When a host could contain a key or token, it appears as its match in the connector's host list, for example "*.example.com", or as "credential-redacted.invalid". The field is null if the organization has a customer-managed key. The activity's `mcp_server_id` still names the connector (MCP server) that supplied the file.